A reviewer on an investment committee needs the main probability, its range and the supporting evidence to survive when a trial forecast is shortened. He asks what is protected from cutting.

The first cutting step in the condense_part prompt of the Clinical Trial Forecast skill (Anthropic's repository anthropics/life-sciences) answers this. It tells Claude to keep the following "untouched in substance":

- The headline numbers with their intervals.
- Every table and figure that grounds a load-bearing step, meaning a step whose parameters top the prompt's ranking of where the forecast's uncertainty sits.
- The Anchored on / Model choice / Why not / Swing bullets for those steps.
- The closing "What the model says" bullets, if present.
- Every equation in an appendix.

The prompt's cutting steps run in order, so this protected list is fixed before any merging, deleting or compressing begins.